`InputRequiredResult`, the Model Context Protocol (MCP) response that asks a client for more input, MUST NOT be sent on client requests outside a short allowed list under proposal SEP-2322, Multi Round-Trip Requests (created 2026-02-03). When the SEP was written, the excluded requests were `PingRequest`, `InitializeRequest`, `CompleteRequest`, `SetLevelRequest`, `ListPromptsRequest`, `ListResourcesRequest`, `ListResourceTemplatesRequest`, `SubscribeRequest`, `UnsubscribeRequest`, `ListToolsRequest`, `GetTaskRequest`, `ListTasksRequest`, `CancelTaskRequest` and `TaskInputResponseRequest`.